`allowed_hosts` on a Claude Tag `oauth2_jwt_bearer` credential treats two hosts in opposite ways. The host of `token_endpoint` can be omitted, because the request to it comes from Claude Tag rather than from Claude. The host of an `instance_url` must be listed whenever the token response contains one, as Salesforce's does. The access token goes only to that URL's host, so leaving it out means no request gets the token. The Claude Tag API is in beta for Claude Enterprise organizations only.